**My callbacks fire twice after a user leaves a Zoom Video SDK session in our React Native app and comes back. My guess is that old listeners are still attached. Does that sound right?**

It does. The Video SDK React Native preflight runbook in the partner-built Zoom plugin for Claude (anthropics/knowledge-work-plugins) says to remove listeners precisely to avoid duplicate callbacks on rejoin. That item is one of three in its cleanup and upgrade check. The runbook also says to leave or end the session and release the helper/client resources. The remaining item concerns upgrades: re-check SDK version compatibility before deployment updates. Review your leave path for both the listener removal and the resource release.